"It's our own server, so the daily review stays local and free, right?" A developer of a brewery's keg-ordering system posts that question in team chat. Her agent sometimes reads a settings file, and the supplier password shows up in the tool's output.

Both assumptions are wrong for risk detection, the feature of self-hosted Claude Managed Agents that has Claude review agent sessions for risky behavior. A check sends the content of each session it reviews to your inference provider, and that includes any credential that appears in a tool result. If a session containing that password is reviewed, the password travels with it. Each review is a call to Claude Haiku 5.5 through the provider, billed to her organization. She should plan for that cost and expect session history to leave the server. Credential vaults, a separate control, keep credentials out of the agent's prompt and sandbox.